Two questions face Claude for every tool offered through the Claude API: is this the moment to use it, and what is the right way to use it? Claude depends heavily on written text from the developer to answer both. A terse "Looks things up" helps with neither question, while "Call this when the user asks about current prices or recent events" spells out the trigger. That text goes in the tool definition's `description` field, which should be written in detail.